**Hosts that `frameDomains` can't include**

`frameDomains` declares the origins that an MCP App embeds in an `<iframe>` inside its view in Claude, but certain hosts are refused in any form. Examples include:

- Anthropic's own domains
- IP addresses
- Private-network names, such as `app.internal`
- Wildcards over a suffix that unrelated parties share, such as `https://*.co.uk`

Writing one of these as a well-formed `https` entry doesn't make it acceptable, and the four items are examples of refused hosts, not the complete set.